Spaces, dots and accented letters are risky in the label that a developer gives a remote MCP server when calling Claude through the beta MCP connector, because Claude Opus 5.6 and Claude Sonnet 5.6 requests can come back with a 400. A label such as `order_lookup-2` avoids the problem: it is brief and sticks to the recommended characters, which are ASCII letters, digits, hyphens and underscores. That label is the `name` field inside `mcp_servers`, which the toolset entry references through `mcp_server_name`.